Finished agent runs clutter the console of a bike-repair booking service. Staff should be able to shelve a run, but only a maintenance job should be able to remove one. So far, the developer has merely hidden the remove button in the interface.

Claude Managed Agents on Claude Platform on AWS lets AWS IAM enforce the split. Archiving and deleting a session are separate actions in the `aws-external-anthropic` namespace:

```text
POST   /v1/sessions               CreateSession
GET    /v1/sessions               ListSessions
GET    /v1/sessions/{id}          GetSession
POST   /v1/sessions/{id}          UpdateSession
POST   /v1/sessions/{id}/archive  ArchiveSession
DELETE /v1/sessions/{id}          DeleteSession
```

The staff role gets `ListSessions`, `GetSession` and `ArchiveSession`, while `DeleteSession` goes to the maintenance job alone. The backend that starts and modifies sessions uses `CreateSession` and `UpdateSession`. In CloudTrail, all six are Data events, the category for high-volume data-plane operations.